Claude Code, Anthropic's agentic coding tool, can be installed through two package managers besides npm. Homebrew covers macOS and Linux, where the tool is installed as the cask `claude-code`:

```bash
brew install --cask claude-code
```

WinGet covers Windows, where the package identifier is `Anthropic.ClaudeCode`:

```powershell
winget install Anthropic.ClaudeCode
```

Both commands appear in the README of the anthropics/claude-code repository.